**Q: If `disableAutoUpdates` is in my Claude Desktop profile and Block automatic updates is on the Claude for Government Config page, which one does the app obey?**

On macOS and Windows, that depends on how the app starts. With `disableAutoUpdates` in the profile, Claude Desktop follows the Config page's **Block automatic updates** setting whenever it starts with a user signed in and can reach Claude for Government. At other starts, such as after a user signs out, it follows the profile key.

Versions earlier than 1.25927.0 behave differently. There the Config page setting alone does not reliably stop updates, and the app follows the profile key at every start. Automatic updates therefore stay off for signed-in users too, until you remove the key.